**Using Skills and subagents together**

Skills and subagents can be combined, and Anthropic's March 5, 2026 guide "Skills explained" suggests doing so when you want subagents with specialized expertise. A Skill is portable expertise that Claude loads when relevant, and a subagent is a self-contained agent that runs a workflow independently. The guide's example is a code-review subagent that uses Skills for language-specific best practices. The pairing joins the subagent's independence with the portable expertise that Skills carry.